Upload first, mount second: that is the order for getting `data.csv` from a developer's disk into a Claude Managed Agents (beta) session using Python. The mount happens when the session is created and needs the uploaded file's ID, so the upload has to come earlier. Step one is `client.beta.files.upload`; step two is an entry in the `resources` argument of `client.beta.sessions.create`.

```python
# Step 1: upload
with open("data.csv", "rb") as f:
    file = client.beta.files.upload(file=f)

# Step 2: mount at session creation
session = client.beta.sessions.create(
    agent={"type": "agent", "id": agent.id, "version": agent.version},
    environment_id=environment.id,
    async_tools={"type": "enabled"},
    resources=[{"type": "file", "file_id": file.id, "mount_path": "/data.csv"}],
)
```